A piano teacher who needs both a lesson and a week of practice mapped out for a student can give Claude a description of that student and the problems, or attach the score in MusicXML or PDF format. Any piece can be the subject of the plan. This planning is the job of piano-lesson-plan, a skill that comes with the Sight Reading plugin in the Claude marketplace.